`mail.port` stands out among the email settings of a self-hosted Claude Managed Agents server as the only one that comes with a default value. That default is `587`, the port used to reach the SMTP server when the setting is absent. The other six settings, `mail.host`, `mail.from`, `mail.recipients`, `mail.username`, `mail.password` and `console.url`, all have no default. The environment variable for the port is `CMA_MAIL__PORT`.